`search_result` blocks, which hold content that Claude can cite, reach Claude through two routes in the Claude Messages API. The first is a custom tool call: the tool fetches content at runtime and returns search results, which supports dynamic RAG (Retrieval-Augmented Generation) applications. The second is top-level content: the developer puts the blocks directly in a user message, which fits content that was pre-fetched or cached.